Finding dead or underperforming links in a README, a campaign, or any document is one task that Claude can take on with Linkly analytics. The same work can include shortening many links at once so they carry consistent UTM tags, and reviewing click performance. In the Linkly plugin listed in the Claude marketplace, the skill that handles this auditing, shortening, and tracking is named link-hygiene.